**If the held-out predictor scores my Binder Gauntlet designs differently from the screen, I'm meant to show both sets of numbers and say they disagree. Have I got that right?**

Yes. In the Binder Gauntlet workflow, from Anthropic's anthropics/life-sciences GitHub repository, the final pass (step 6) runs the selected designs through a held-out predictor, a structure predictor that was not used during screening in steps 3–5. The numbers from that pass are placed in the report alongside the screening numbers, so both sets appear, and the report states the disagreement between them. The step catalogue ties this to section 9 of the Binder Gauntlet guide, which asks for it and which explains what good results look like and what to check by hand.